**Saved a remote session's ID last week, and today the Compliance API messages endpoint gives me 404 for it. The session isn't in the list either. What happened?**

That pair of symptoms matches a deleted session. Remote sessions are sessions that run in the cloud. Once one is deleted, the Compliance API stops listing it, and the messages endpoint returns 404 for it.

Chats behave differently: a chat that a user deletes in claude.ai stays listed with `deleted_at` populated, although its content is gone. A deleted remote session leaves no such listing entry. To keep remote session transcripts beyond deletion, export them to your own archive as you ingest them.